**`vault_id` and `credential_id` in Delete a Credential**

`vault_id` and `credential_id` are the two path parameters of the Claude API's beta Delete a Credential endpoint. Both are strings. `vault_id` is the identifier of the vault containing the credential, and `credential_id` is the unique identifier of the credential to delete. They fill the two placeholders in the route:

```
DELETE /v1/vaults/{vault_id}/credentials/{credential_id}
```